Porting a shell script into a Claude Code mod, Yuki expects the before-tool event to carry the same fields the script used to read from stdin, and she can't find them.

Mods handle settings hook events by prefixing the name with `classic.`, and `classic.PreToolUse` is the exception to the usual shape. Its event object `e` describes only the tool call: `e.tool` holds the tool's name, and a built-in tool's arguments appear as fields, such as `e.command` for Bash.

```javascript
on('classic.PreToolUse', async ($, e, next) => {
  if (e.tool === 'Bash') $.ui.log('About to run: ' + e.command)
  return next(e)
})
```

On every other `classic.` event, `e` has the fields that the matching settings hooks read from stdin. By default, the built-in guard skips `classic.` hooks in a mod Yuki installs when she is on a Team or Enterprise login or a managed machine.